**Q: I'm new to this. We invest in several funds, and I'd like to see whether we're concentrated in the same companies or sectors once everything is added up. Which part of the Chronograph LP plugin does that?**

Use `chronograph-look-through-exposure-scan`. Look-through exposure is the underlying exposure that an LP (limited partner, the investor) has through its funds, and this component of the Chronograph LP plugin in the Claude marketplace aggregates it across funds. It groups the exposure six ways: by company, sector, geography, vintage, strategy and currency. It also surfaces concentration, and it does this work using the Chronograph top-exposures tool. The plugin includes a look-through exposure agent under the same name.